**How file downloads from Claude appear in the compliance feed**

The way a file is downloaded decides its activity type in the Compliance API feed at `GET /v1/compliance/activities`. A download by file ID is logged as `claude_file_viewed`. A download through a Claude app from a chat's sandbox, in the person's own chat or a chat shared with them, is logged as `claude_file_exported`, the type also used for exports to an external storage destination. Counting `claude_file_exported` records does not count files, because a multi-file download produces a single activity.